**Can a person on my team check what a Claude Managed Agents dream produced before our agents rely on it? Is the result some special object?**

Yes, they can, and the result is an ordinary memory store in your workspace. A dream (research preview) reorganizes an input memory store into a new one. When its `status` is `completed`, the `memory_store` entry in `outputs` references that new store, fully populated. Your reviewer can read it in the Claude Console or through the Memory Stores API.

After the review you have two paths. To adopt it, attach it to future sessions as a `memory_store` resource, either replacing the input store or sitting alongside it. To reject it, delete or archive the output store. The input store is unmodified in both cases.